# Anatomy of a Claude Code Plugin Slash Command

Anthropic's claude-plugins-official repository on GitHub contains a plugin named plugin-dev, and one of its skills, command-development, teaches how to write Claude Code slash commands. Its examples file, `plugin-commands.md`, presents ten sample commands built for plugins: simple plugin command, script-based analysis, template-based generation, multi-script workflow, configuration-driven deployment, agent integration, skill integration, multi-component workflow, validated input command and environment-aware command.

In these examples a command is a Markdown file kept in the plugin's `commands/` directory. YAML frontmatter sits at the top between `---` lines and holds fields such as `description`, `argument-hint`, `allowed-tools` and `model`. The prompt text follows below it.

The first example, `commands/analyze.md`, is a single-purpose command:

```markdown
---
description: Analyze code quality using plugin tools
argument-hint: [file-path]
allowed-tools: Bash(node:*), Read
---

Analyze @$1 using plugin's quality checker:

!`node ${CLAUDE_PLUGIN_ROOT}/scripts/quality-check.js $1`

Review the analysis output and provide:
1. Summary of findings
2. Priority issues to address
3. Suggested improvements
4. Code quality score interpretation
```

Two mechanisms work together here. `$1` is the first positional argument, and the `@` prefix turns it into a file reference. The line that opens with an exclamation mark and a backtick is inline bash execution, which runs the plugin's quality checker on that same argument.

The script's location begins with `${CLAUDE_PLUGIN_ROOT}`, an environment variable that gives plugin commands a portable path to files bundled with the plugin. Other examples in the file build paths under `${CLAUDE_PLUGIN_ROOT}/scripts/`, `${CLAUDE_PLUGIN_ROOT}/templates/` and `${CLAUDE_PLUGIN_ROOT}/config/` in the same way.